**Will a security check on every edit eat my usage and block Claude's writes?**

*Claude Code edits dozens of files per session for me. I'm picturing a model call each time, plus the same warning repeated endlessly.*

None of those things happen with the security-guidance plugin's per-edit check. When Claude writes to a file, the plugin scans the new content for known risky patterns using a pattern match. No model is called, so this layer adds no usage cost. It also doesn't stand in front of the write: the check runs after the edit lands, and any warning is appended to Claude's context for its next step. Repetition is limited too. Each warning fires once per pattern per file per session, so further matches in the same file don't flood the conversation.